The add-on used by Claude's Blender connector has its updates announced inside Blender. When an update is available, Blender shows a notification in its status bar. This add-on is the component installed in Blender, from the install link on the Blender MCP Server page, so that Blender and Claude Desktop can communicate.